Tomás wrote his first Claude Code mod to show a test summary line in the terminal transcript. His command handler asks for the line, but he hasn't written any code that says what the line contains.

Showing a transcript row from a mod takes two steps. First, the mod calls `$.ui.place` with an `id`, which needs Claude Code v2.1.314 or later. Second, it draws the row in a `ui.render` hook, the hook that returns what to draw at a render site (a place where a mod can draw). For rows, the site is `Placed`.

```javascript
on('command.run', { command: 'test-summary' }, async ($) => {
  const placed = await $.ui.place({ id: 'test-summary' })
  return placed.isPlaced ? {} : { text: 'Tests: done' }
})

on('ui.render', { component: 'Placed' }, async ($, e, next) => {
  if (e.props.plugin !== $.plugin.name || e.props.id !== 'test-summary') return next(e)
  const { Text } = $.ui.resolve(e)
  return Text({ children: ['Tests: done'] })
})
```